Anthropic's guide "The AI Investment Firm" states an outcome for using AI agents in middle-office operations. The operations team works through the breaks that need judgment, a break being a mismatch found when positions, trades and cash are reconciled. Agents, meanwhile, handle routine work, and the guide's examples of that work are inbox triage and statement checks.